Claude Code on Google Cloud, when used with the self-hosted Claude apps gateway, warns developers in the CLI as they approach their spend cap. The first warning comes past 75% and the second past 95%. These threshold alerts are aimed at developers, whereas Google Cloud Billing alerts are meant for admins. Once the cap is reached, the gateway returns 429 until the period resets or an admin raises the cap.